A Linux bot built on the Zoom Video SDK needs a session name, a JWT token and, optionally, a session password. Zoom Video SDK credentials obtained from marketplace.zoom.us are used to generate the JWT. In the setup from the `video-sdk/linux` skill of the Zoom plugin for Claude, these values go under the keys `session_name`, `token` and `session_psw` in a file placed in the `bin/` directory, named `config.json`.